**How to check freshness before reporting from plant exports**

These steps follow `shared/absent-is-not-zero.md`, the guidance shared by the skills in Anthropic's Claude for Manufacturing plugin. An export here means a file that a plant system writes on a schedule. The guidance sums up its position as "Freshness is a headline, never a footnote."

1. **Check window overlap before anything else.** A window is the date range that a data source covers. Windows that do not overlap cannot be joined. A production export for 1–31 August set against an ERP pull for 1 August–3 September creates mismatches out of nothing, and the guidance says overlap problems explain most large mismatch counts.

2. **State each timestamp and window up front.** An export that is weeks old and unnoticed is the normal failure, so every skill that reads an export opens with these details. If a system could have been live but is being read from a file, name that data as export-sourced so nobody assumes it is this morning's.

3. **Put a missed export at the top.** If last night's file did not land, only a safety implication goes above that notice. Do not silently reuse yesterday's file. A production report built on stale data gets believed and acted on, which makes it worse than no report.

4. **Distrust future timestamps.** Created, modified or transaction dates later than the run time mean a clock is ahead or data was seeded wrong. Raise a critical freshness finding, name the data source and its latest such timestamp, and give no age or "as of" for it. A future due or promised date is a commitment and is exempt.

5. **Label partial data as partial.** When one line's or one system's export is missing, report what is present and name what is absent, so that no part of the report quietly shrinks.